**Q: I'm new to editing Claude Code's settings.json. How exactly do I write the default cloud environment in there? The dot in the name confuses me.**

The dot in `remote.defaultEnvironmentId` stands for nesting: `defaultEnvironmentId` goes inside an object named `remote`. This example selects an Anthropic-hosted environment, which you can recognize by the `env_` prefix, as the default for cloud sessions created from the CLI:

```json
{
  "remote": {
    "defaultEnvironmentId": "env_0123abcd"
  }
}
```

Editing by hand isn't required. When you run the `/remote-env` command in Claude Code and pick an environment, Claude Code writes this key to your user settings file, `~/.claude/settings.json`, for you.